Latency in an application built on the Claude API is judged per completed task, and the wait that counts is the one the application's users actually feel. Four measures identify where that wait comes from. Time to first token covers the delay before the response starts. Time to first visible output covers the delay before usable text or a tool call begins. Time to finish runs until the response is complete. Output speed is the rate at which tokens arrive between the first and the last.